**I start a timer when Claude's response finishes and send my cache-refresh request 4 minutes later, yet I still see cache writes. Why?**

The timer starts too late. The prompt cache's 5-minute lifetime runs from the start of the request, so time spent waiting on the response has already used up part of it.

Send the first keep-alive request (the `max_tokens: 0` replay that refreshes the cache) within 4 minutes of the previous request's start. Repeat every 4 minutes until the next real turn arrives or the session ends. A late refresh rescues nothing: once the entry has expired, the next request re-writes the cached prefix at the cache write price, whether it is a keep-alive request or a normal turn.